**Q: I'm new to Claude Code and keep hearing people say "make it deterministic." What does that mean here?**

A deterministic instruction is one that you configure and that Claude Code applies itself instead of leaving it to the model. The distinction is between two parts of the system: Claude is the model, and Claude Code is the harness that runs it. Hooks, deny rules and managed settings are deterministic because the harness applies them.

The contrast is a non-deterministic instruction, such as your prompt, `CLAUDE.md` or a skill. You write those, Claude reads them, and Claude decides what to do with them. It usually complies, but without a guarantee. Every instruction you give Claude Code is one of these two kinds.